**`Literal["user", "assistant"]` roles and the Python `MessageParam` union**

`Literal["user", "assistant"]` describes a variable that may hold either role, and a dict built as `{"role": role, "content": text}` from it matches no member of the `MessageParam` union in the Anthropic Python SDK v2. Only type checking is affected. Build the dict for one role at a time:

```python
def to_message(role: Literal["user", "assistant"], text: str) -> MessageParam:
    if role == "user":
        return {"role": "user", "content": text}
    return {"role": "assistant", "content": text}
```